Running every Claude Managed Agents session in its own container on a self-hosted environment means separating two jobs: claiming work from Anthropic's queue, and executing the agent's tools. A thin orchestrator does the claiming and launches a new container for each `work` item it receives, and the tools run in that container. The component for the claiming half is the SDK's mid-level work poller: `client.beta.environments.work.poller` in Python, `WorkPoller` in TypeScript, `environments.NewWorkPoller` in Go. When a single process doing both jobs is acceptable, the simpler choice is `EnvironmentWorker.run()`.